# How to Authorize a Zoom User with PKCE in Node.js

These steps come from the `zoom-oauth` skill in the partner-built Zoom plugin (`anthropics/knowledge-work-plugins`). PKCE, short for Proof Key for Code Exchange, adds a random verifier and its hashed challenge to Zoom's authorization code flow.

1. Generate the verifier and challenge, then build the authorization URL.

```javascript
const crypto = require('crypto');

function generatePKCE() {
  const verifier = crypto.randomBytes(32).toString('base64url');
  const challenge = crypto.createHash('sha256').update(verifier).digest('base64url');
  return { verifier, challenge };
}

const pkce = generatePKCE();

const authUrl = `https://zoom.us/oauth/authorize?` +
  `response_type=code&` +
  `client_id=${CLIENT_ID}&` +
  `redirect_uri=${REDIRECT_URI}&` +
  `code_challenge=${pkce.challenge}&` +
  `code_challenge_method=S256`;
```

2. Save `pkce.verifier` in the session, because the callback needs it. The URL itself carries the challenge, not the verifier.

3. When Zoom redirects back with an authorization code, exchange the code and the stored verifier for a token.

```bash
POST https://zoom.us/oauth/token?grant_type=authorization_code&code={CODE}&redirect_uri={REDIRECT_URI}&code_verifier={VERIFIER}

Headers:
Authorization: Basic {Base64(ClientID:ClientSecret)}
```

4. Call the API with the access token as a bearer credential.

```bash
GET https://api.zoom.us/v2/users/me

Headers:
Authorization: Bearer {ACCESS_TOKEN}
```

5. Write `me` where a `userID` would go to address the user tied to the token. The skill lists three such endpoints: `/v2/users/me` accepts GET and PATCH, `/v2/users/me/token` accepts GET, and `/v2/users/me/meetings` accepts GET and POST.